To hand a Claude plugin to a few chosen colleagues rather than to the whole organization, a user on a Team or Enterprise plan can select Share. A sales lead might use it to give a renewal-scoring plugin to particular reps, for example. A plugin packages skills and other files so Claude can perform a specific job. The Share option comes with those two plans, and other routes, such as a `.plugin` file or GitHub hosting, also exist.